A dog groomer is told during her month-end close that some bank transactions in her operating account are still uncoded, and she asks Claude to show her which ones. It cannot list them: according to the month-end-prep skill in Anthropic's Small Business plugin, uncategorised bank lines are not available through the Zoho Books connector, which supplies only a count per account in `uncategorized_transactions`. The skill therefore tells Claude to give her the count and the account name, and to say that the lines are categorised in Zoho Books itself, under Banking → account → Uncategorized, before the close advances. The groomer opens that screen for her operating account, codes the lines there, and the close can then move on.